**Q: I archived a Claude Managed Agents deployment, but it still shows `"status": "active"`. Did the archive fail?**

Not necessarily. In the Claude Managed Agents beta, the deployment object (the shape returned by `POST /v1/deployments`) has a computed `status` with only two values. `"active"` says the deployment can run sessions, and `"paused"` says it is paused. There is no `"archived"` status, and archived deployments report `"active"` as well.

The field that settles it is `archived_at`. It is null for a deployment that hasn't been archived and holds the archive time for one that has:

```json
{ "status": "active", "archived_at": null }
```

That fragment describes a live deployment. If `archived_at` held a timestamp, the same `status` would describe an archived one, so check both fields in your code.